`BatchResultsParams` and `BatchCreateParams` are parameter classes for the Batch API in the Claude API Java SDK. Together with `MessageBatch` and `MessageBatchIndividualResponse`, they sit in `com.anthropic.models.messages.batches`. That package is nested under `com.anthropic.models.messages`, the non-beta messages package, so each import carries the extra `batches` segment.

```java
import com.anthropic.models.messages.batches.BatchResultsParams;
import com.anthropic.models.messages.batches.BatchCreateParams;
import com.anthropic.models.messages.batches.MessageBatch;
import com.anthropic.models.messages.batches.MessageBatchIndividualResponse;
```